**Q: I have a folder of large videos on my Windows machine. Is there a Claude plugin that can make them smaller without my uploading them somewhere?**

VideoRecompress Studio, listed in the Claude marketplace on claude.com, is built for that job. It gives an AI agent access to the VideoRecompress Studio application on a Windows PC, so the agent can shrink video files with H.265 or AV1, two video compression formats, and with GPU encoding, where the graphics card does the encoding work. It handles a single file or an entire folder. According to its marketplace listing, VideoRecompress Studio runs locally on your files, so the work happens on the PC where the videos are stored.